**The life of one section under the doc-coauthoring skill, in order**

Stage 2 of the doc-coauthoring skill in Anthropic's anthropics/skills GitHub repository is titled "Refinement & Structure". It aims to build a document one section at a time by brainstorming, curating and refining iteratively. The skill numbers six steps, and each section of the document moves through them in this sequence.

**Step 1, Clarifying Questions.** Claude asks what should be included.

**Step 2, Brainstorming.** Claude produces a numbered list of things the section might contain. The list runs from 5 to 20 options, and the section's complexity sets the length. The skill names two things to look for: context the user shared that might have been forgotten, and angles or considerations not yet mentioned. At the end of the list, Claude offers to brainstorm more if the user wants additional options.

**Step 3, Curation.** The user indicates which options to keep, remove or combine.

**Step 4, Gap Check.** Sitting between curation and drafting, this step has Claude look at what the user selected and ask if anything important is missing for that section.

**Step 5, Drafting.** Claude writes the content in place of the placeholder text.

**Step 6, Iterative Refinement.** The draft is revised through what the skill calls surgical edits, guided by the user's feedback.

The cycle then repeats for all remaining sections.